**Q: A few people at a customer's company can't authorize our Zoom app, while users elsewhere have no trouble. Could their admin be the one blocking it?**

Yes, that is possible. The zoom-oauth skill in the partner-built Zoom plugin (in the anthropics/knowledge-work-plugins repository) notes that some Zoom accounts require pre-approval from a Marketplace admin before their users can authorize apps. On such an account, a user can request that pre-approval from their admin. Role permissions are a second thing to check: account-level apps, meaning apps that use admin scopes, require the appropriate role permissions. Only some accounts have the pre-approval requirement, so the same app can be authorized freely by one organization's users and wait on an admin in another.